**Q: How does Claude actually work an alert with claude-tag-oncall, and will it fix things or only report?**

The `incident-investigate` skill can start from a one-line ask or an alert thread. It restates the symptom, then runs three checks in parallel: what changed, where errors concentrate, and the paging history. From there it proposes a fix, carries it out once a person confirms, and verifies the before/after result.

A request isn't always needed to get started. By default the skill also does the first pass on alert posts nobody asked about, after judging that the post is an alert rather than ordinary chat. The fix still waits on a person's confirmation.